**File listings changed shape after an SDK upgrade**

A team running a real-estate listing site upgrades Anthropic's Python SDK to 1.2.0. Their code calls `client.beta.files` to list uploaded floor plans, and the responses now look different.

The change is expected. From a specific release of each SDK, the Files API beta namespace stops sending the `files-api-2025-04-14` beta header. It returns the same shapes as the stable namespace (`client.files` in Python), under type names prefixed with `Beta`.

| SDK | Changed in |
| --- | --- |
| Python | 1.2.0 |
| TypeScript | 0.122.0 |
| C# | 12.44.0 |
| Go | 1.68.0 |
| Java | 2.59.0 |
| PHP | 0.45.0 |
| Ruby | 1.67.0 |
| Rust | 0.1.0, the first release |

Without that header, a list response is `{ data, next_page }`. The team updates its loop to pass `next_page` back as the `page` query parameter.